**Q: I bounce between Opus 5.5 and Opus 4.7 in Claude Code. What happens to fast mode each time I switch?**

Fast mode, the high-speed and higher-cost configuration, follows your model. Opus 4.7 doesn't support it, so moving there turns it off, as happens with most unsupported models. When you return to a supported Opus model such as Opus 5.5, it comes back on, provided your saved preference is on.

Per-session opt-in, the configuration that resets fast mode each session, changes the return trip. With it set, you run `/fast` yourself to turn fast mode on again.